**No warehouse hooked up, no file uploaded. What does /explore-data do?**

It has Claude ask you for something to profile. In the data plugin of Anthropic's knowledge-work-plugins repository, the /explore-data skill covers this case: when there is neither a data warehouse connection nor a file, Claude is to ask you either to provide a table name, with your warehouse connected, or to upload a file. There is also a fallback. If you describe the schema of a table, the skill tells Claude to give you guidance on which profiling queries to run.